An interrupted request to sign a Claude Enterprise member out everywhere, a beta Admin API feature, never reaches the audit log. Organizations that have the Compliance API can still find it, flagged with `completed` set to `false`. The same place records finished sign-outs under the event `org_user_trusted_devices_revoked`, along with how many trusted devices and sessions were ended. That place is the Activity Feed.